How long can a frozen call to the telemetry server hold up the agent? An engineer at a wind farm operator needs that figure for a runbook. Her maintenance agent queries turbine readings, and she has not given the connection any time limit of its own.

The agent runs on Claude Managed Agents (beta) in a self-hosted sandbox. Its worker, the process that claims sessions and runs them on her hosts, uses the Go SDK, and the telemetry service is a wrapped MCP server. With no timeout on the MCP client, the Go worker falls back on its tool call limit as the backstop. That limit fires after 325 seconds, and the hung call then becomes an error tool result. The runbook entry is therefore 325 seconds. If that is too long for a maintenance query, she should set a timeout on the MCP client.